**Q: Oh no, `/usage` in Claude Code says `rate limited until 3:14am`. Am I locked out of Claude until then? I have a deadline tonight!**

You can keep working. That message concerns only the lookup of your plan limits: Claude Code can't fetch them again before the time shown. It doesn't say your work with Claude is restricted.

The retry key in `/usage` is `r`, but pressing it before 3:14am will bring back the same message. Wait until the stated time has passed, then press `r` to load fresh plan-limit data.